**A labeled spreadsheet uploaded to a project versus a chat**

When a member of a Claude Enterprise organization uploads a labeled spreadsheet, where its label can be read depends on the destination. Uploads to either a project or a chat had their labels shown in the Compliance API Activity Feed from December 9, 2026, the day Security center left beta for these organizations. Chat files had two more options: the file metadata endpoint and the chat messages endpoint. The labels, supported in beta, are Microsoft Purview sensitivity labels (MIP labels).